**The bootstrap response as Claude Desktop's effective configuration**

A bootstrap response is the JSON that an organization's self-hosted bootstrap server returns for a user. When one is available, it is Claude Desktop's effective configuration. The MDM profile supplies the trust anchor: `bootstrapUrl`, the optional `bootstrapOidc` or `bootstrapHeaders`/`bootstrapHeadersHelper`, and the `bootstrapEnabled` opt-out. For any key that the bootstrap server is permitted to set, Claude Desktop does not consult MDM.